**What do Claude Enterprise in-app surveys ask if I leave the defaults alone?**

The default questions focus on value, and there are four topics. Members are asked about the most valuable thing they have done with Claude recently, and how Claude changed the time that work took. They are also asked which use of Claude a teammate should copy. The last question poses a hypothetical: if the team lost access tomorrow, what would break or slow down first? In-app surveys are the Claude Enterprise feature for adding the team's own perspective on its work with Claude, and admins can customize or remove any of these questions.